"Do we need a second role for experimental calls?" asks a developer at a wine-pairing app. The staging build sends an opt-in header for a feature still in beta, and she has started cloning the production IAM role, searching for a beta-flavored permission to attach.

No such permission exists on Claude Platform on AWS. Every API route maps to an IAM action in the `aws-external-anthropic` namespace, and that action also authorizes requests that carry the `anthropic-beta` header. Beta variants of a route need no separate action. The statement that production already uses covers `POST /v1/messages` with or without the header:

```json
{
  "Effect": "Allow",
  "Action": "aws-external-anthropic:CreateInference",
  "Resource": "arn:aws:aws-external-anthropic:{region}:{account-id}:workspace/{workspace-id}"
}
```

Other routes follow the same rule. `CountTokens`, for instance, authorizes `POST /v1/messages/count_tokens` whether or not `anthropic-beta` is present.